Projects from the standalone Claude Science app come to Claude together with their chats and files. Project memory can come as well, unless the organization has HIPAA compliance enabled. Connections are a different matter: some of them need setting up again in Claude, and remote compute is one of these. An admin may need to allow remote compute before a member can reconnect it in Claude Science in Claude.